**Tunnel OAuth configuration and split metadata compared**

Tunnel OAuth configuration and split metadata are alternatives for making OAuth sign-in work through an MCP tunnel in Claude Enterprise; complete only one. With Tunnel OAuth configuration, a connector setting holds the endpoint URLs, and the OAuth metadata documents of the authorization server and the MCP server stay unchanged. With split metadata, those documents list one hostname for browsers and, for Claude, a tunnel hostname (an address only Claude can connect to). Both require a tunnel route to the authorization server first. That route has no connector of its own.